**Can the event stream tell a client when a run will expire?**

A deadline can't be read from the events of a Claude Managed Agents session (beta), because no event reveals what lifetime the agent gave a workflow run, the execution of its agent-written program. Without a lifetime set by the agent, the run gets 24 hours, and that time passes even during a pause. Whichever value applies, reaching it ends the run with `timeout_error`.